A laundromat network's admin panel lets technicians type any header name when they set up how Claude reaches machine-monitoring services. The developer wants the panel to reject impossible names on the spot.

The panel creates `bearer` credentials through the Claude Tag API (beta, Claude Enterprise organizations only). This type adds HTTP headers to Claude's request, but eight names and one prefix are off limits. Because the API ignores case in names, the check in this Python snippet lowercases first:

```python
BLOCKED = {"connection", "content-length", "host", "keep-alive",
           "te", "trailer", "transfer-encoding", "upgrade"}

def is_blocked(name):
    lowered = name.lower()
    return lowered in BLOCKED or lowered.startswith("proxy-")
```

So `Connection`, `Content-Length`, `Host`, `Keep-Alive`, `TE`, `Trailer`, `Transfer-Encoding`, `Upgrade` and anything beginning with `Proxy-` can't be set by a Bundle's `bearer` credential.